**The Claude Code CLI Dev Container Feature**

Anthropic's GitHub repository anthropics/devcontainer-features holds Dev Container Features, which are components that a project adds to its development container by listing them in the container's configuration file, `devcontainer.json`. One of them lives in the directory `src/claude-code`. Its name is Claude Code CLI, its id is `claude-code`, and its job is stated in one line: "Installs the Claude Code CLI globally". A dev container built with the feature therefore gets a global installation of the Claude Code command-line interface.

A project turns the feature on through the `features` block of `devcontainer.json`. The key is the feature's address on ghcr.io, ending in `claude-code:1`, and the value is an object:

```json
"features": {
    "ghcr.io/anthropics/devcontainer-features/claude-code:1": {}
}
```

The object in this example is empty. The feature's README has an options table with columns for an option's id, description, type and default value, and that table has no rows. Every example in the README passes `{}` as the value, which matches the absence of listed options.

Besides the command-line tool, the feature carries one editor customization. Under its VS Code extensions heading, the README names a single extension, `anthropic.claude-code`. A developer reading the feature's definition will find two things described: a global install of the Claude Code CLI, and that one VS Code extension.